Because the platform, not the agent, assembles what the advisor model receives, a consultation in Claude Managed Agents (beta) leaves no outgoing message on the session stream, and it produces no tool call event of type `agent.tool_use`. Counting consultations by either signal will therefore find nothing. If you want to see the advice recorded from the advisor's side, list the advisor thread's own events, where it is stored as an `agent.thread_message_sent` event. Amazon Bedrock does not support advisors.